A comic-book collection tracker notes `expires_in: 3600` after a Claude login and assumes that the token holding the collector's identity is good for an hour. A check that runs twenty minutes later reports it as expired.

The response from signing in with Claude, a Beta Service, holds two tokens with separate lifetimes. The `expires_in` value of `3600` and the `token_type` of `Bearer` describe `access_token`, which expires after 1 hour. Sign-in doesn't use that token. The only field that identifies the person is `id_token`, returned when the scopes include `openid`, and it expires 10 minutes after issue.

The tracker should validate the ID token within those 10 minutes and take its expiry from the token's `exp` claim instead of `expires_in`. To see which scopes were granted, it reads the response's `scope` field.